**Worked example: tracing a conversation that uses the Claude bash tool**

An application has enabled the bash tool (`bash_20250124`) on the Claude API, which lets Claude ask the application to run shell commands. This trace shows three situations that the handler must be ready for.

**A single command.** The user asks which Python files are present. The response comes back with `stop_reason: "tool_use"` and a `tool_use` block, which holds an `id`, `"name": "bash"` and this input:

```json
{
  "command": "ls *.py"
}
```

The application takes `input.command` and executes it in its bash session. Whatever the command printed, on stdout as well as stderr, goes back combined in one `tool_result` block. Every call follows this single round trip, after which Claude either wants another command in that session or writes a text reply.

**Two commands at once.** Suppose a later response contains two `tool_use` blocks, the first installing a package and the second running a script. The application runs the installation, then the script, both in the same session. It returns the two results together in one `user` message.

**A restart.** Suppose the next input is this:

```json
{
  "restart": true
}
```

The `command` field is absent, which is valid. Claude has two input fields for this tool: `command`, mandatory unless a restart is being requested, and `restart`, which is optional. The application kills its shell process, starts a new one, and sends a `tool_result` that confirms the restart.